**Q: Is the original `cma-mcp` code still retrievable from claude-cookbooks? I'd like to compare it with the new version.**

Yes. The last version of the Managed Agents MCP server code that lived in anthropics/claude-cookbooks is at commit `6b671ef`, in the `managed_agents/cma-mcp` directory:

```
https://github.com/anthropics/claude-cookbooks/tree/6b671ef60ada2a8d3b0c07cadb424172da5135f5/managed_agents/cma-mcp
```

The example now lives in anthropics/claude-quickstarts at `managed-agents/mcp-server-typescript`. When you compare the two, expect the nine tools and both transports to work the same way. The differences listed for the move are in setup: the directory name, the bearer token variable, the HTTP server's default binding, the new `ALLOWED_AGENT_IDS` variable, and how the environment is defined.